On long inputs, omission rather than hallucination is the dominant error, according to the failure catalog of clinical-note-extract, Anthropic's skill for extracting data from clinical notes. Given a request of the form "list all X", the model can hand back part of the list as though it were everything. The orchestrator's completion report (`SKILL.md` step 4) is there to guard against this, and `failure-modes.md` names the problem silent output truncation, number 6 of eight.